# Questions and answers: Claude Tag and your own claude.ai account

Claude Tag works in Slack under a configuration set per scope (a channel, a workspace, or the whole organization). People who already use claude.ai often expect their own setup to carry over.

**I connected a service in claude.ai. Does my channel now have it?**
No. The connectors, skills, and MCP servers in your own claude.ai or Claude Desktop account are personal, and they are not part of any channel's configuration. Claude Tag's connectors, plugins, and skills are a separate set that applies per scope.

**Why can't I see the channel's connectors in my claude.ai connector list?**
The separation runs in both directions. A channel's connectors are not listed among your personal connectors in claude.ai.

**Can Claude ever use my personal connectors in a channel?**
Yes, under two conditions: the task is your own, and you have allowed it first.

**Whose permissions apply in that case?**
Yours. Work done through your personal connector runs with your permissions, and it is recorded under your name.

**Will Claude read my claude.ai Project when I talk to it in Slack?**
No. Claude Tag reads neither a Project's instructions nor its knowledge in Slack.

**Can an admin link our channel to a Project?**
No. A channel can't be pointed at a Project. Guidance that should always apply in the channel goes into the channel's custom instructions, which Claude reads in every session there.